Profile, permissions and connected workspaces each have a corresponding tool name when Ontora is connected to Claude: `get_profile`, `get_my_permissions` and `list_connected_workspaces`. On the organization side, the tools are `resolve_organization_names` and `get_organization_entity`. All five belong to the Ontora connector, which users set up by signing in with an Ontora account and choosing the workspaces to connect.